You want a call from the Anthropic Python SDK to appear as a child of a step you named, such as `summarize_issues`, in your OpenTelemetry trace. Indentation does the job. Obtain a tracer for your service, open the span in a `with` statement, and write the call in the body. The example sends a `user.message` event to an existing beta session through `client`, an Anthropic client:

```python
from opentelemetry import trace

events = [{"type": "user.message", "content": [{"type": "text", "text": "Summarize the open issues"}]}]
tracer = trace.get_tracer("my-service")
with tracer.start_as_current_span("summarize_issues"):
    client.beta.sessions.events.send(session.id, events=events)
```

The two OpenTelemetry calls involved are `trace.get_tracer` and `tracer.start_as_current_span`.